What is the smallest description of an agent that can actually do things? A hobbyist planning a home-brewing log helper asks this, and she does not want to approve every command by hand during early experiments.

On self-hosted Claude Managed Agents, a short Markdown file is enough. Its frontmatter holds the name, model and tools, and a single sentence forms the body. She saves this as `quickstart-agent.md`:

```markdown
---
name: Quickstart agent
model: claude-opus-5-6
tools:
  - type: agent_toolset_20260401
---

You are a helpful assistant.
```

The file gives the agent the built-in tools and lets it run them without asking first. With the `ant` CLI pointed at her server, `ant apply --yes quickstart-agent.md` creates the agent. The Docker Compose stack is for development, and agent tools run in containers on its host, so she uses a machine that holds nothing she needs to protect.